A code block is the workaround for sharing a Claude Code deep link on platforms, such as GitHub, whose Markdown renderers strip `claude-cli://` links. Placing the URL in a code block keeps it visible on the page:

```text
claude-cli://open?repo=acme/payments&q=review%20open%20PRs
```

Readers then copy the address and paste it into their browser's address bar, which passes it to the operating system and opens Claude Code in a new terminal, provided the `claude-cli://` handler is registered on their machine.